The example error handler in the Zoom plugin's video-sdk/web skill wraps the Zoom Video SDK for Web's `client.join()` call in try/catch. It tests `error.reason` for one of three substrings, `'signature'`, `'Session'` or `'Permission'`, marks a different response for each in a comment, and logs the error in every case.

```javascript
try {
  await client.join(topic, signature, userName, password);
} catch (error) {
  if (error.reason?.includes('signature')) {
    // Regenerate signature and retry
  } else if (error.reason?.includes('Session')) {
    // Show "Waiting for host..." and poll
  } else if (error.reason?.includes('Permission')) {
    // Guide user to enable permissions
  }
  console.error('Join failed:', error);
}
```